Section 9.2 (Sample Size Determination) of a protocol drafted with Anthropic's clinical-trial-protocol skill includes a paragraph on power for secondary endpoints. It states that the sample size is powered for the primary efficacy endpoint only, and it acknowledges that the study is not formally powered for multiple comparisons across all secondary endpoints. If power is limited, the secondary endpoint analyses may be considered exploratory and hypothesis-generating. The skill lives in the anthropics/life-sciences GitHub repository, and this instruction belongs to its Step 4, which covers protocol operations and statistics.